Anthropic Interviewer responses from sessions completed in December 2025 are de-identified when Anthropic staff read them directly. If Anthropic's product and research teams review a participant's responses, those responses are separated from the user ID during the review. An email address is an example of such a user ID. Anthropic Interviewer is the research survey tool that runs on the Claude Free, Pro and Max plans, and this de-identification covers direct review by the product and research teams.